**Q: I keep seeing "Skills Over MCP" mentioned in Model Context Protocol discussions. What is that group actually for?**

Skills Over MCP is a Working Group (WG) in the Model Context Protocol (MCP) community. Its job is to define how agent skills are discovered, distributed, and consumed through MCP. In this context, "agent skills" means rich, structured instructions for agent workflows.

The mission has three parts: how skills are found, how they are delivered, and how they are used once they arrive over the protocol. Native skills support in host applications already showed strong demand for skills. The group's main published result is the official Skills extension, `io.modelcontextprotocol/skills`, which it continues to maintain.